Two `configs` entries make up the recommended baseline for the Claude Managed Agents prebuilt toolset, `agent_toolset_20260401`:

```yaml
configs: [{name: web_fetch, enabled: false}, {name: web_search, enabled: false}]
```

They keep both web tools off, and they are always written out so that the config does not lean on the API default. An entry changes to `enabled: true` only when the job names a need for it: `web_search` for finding pages, `web_fetch` for reading a URL. A general-purpose or open-ended job does not qualify.